An agent that makes many Claude Messages API calls in quick succession normally repeats its growing history in each one. The API can hold that history for a short while, leaving each later call to carry just what is new. This storage comes on a best-effort basis: an application should assume expiry 5 minutes after the API last stored a response, and deletion happens within 1 hour of the last use at the latest. The application should still retain the messages itself. The feature is called message threads, and it is in beta.